# Decision guide: is a workload ready for Claude Sonnet 5.6?

**Does the work fit the model?** For well-scoped coding, agent, and enterprise workloads, Claude Sonnet 5.6 (`claude-sonnet-5-6`) offers the best combination of speed and intelligence. If an application on Claude Sonnet 5.5 does that kind of work, the next step is finding what the move would break.

**Start with an audit.** Claude can do the check. This command asks it to list the breakages and leave the code untouched:

```text
/claude-api list what breaks moving to claude-sonnet-5-6. Don’t edit code.
```

The questions below cover three areas to weigh.

**Does the code leave effort unset?**
- *Yes:* the effort level will drop from `high`, the Claude Sonnet 5.5 default, to `medium`, the Claude Sonnet 5.6 default. Either accept `medium` or set `high` explicitly.
- *No:* the changed default doesn't apply. A given level doesn't mean the same amount of thinking on each model, so test several levels on real tasks.

**Do batch requests rely on the `output-300k-2026-03-24` beta header?**
- *Yes:* the higher batch output limit that this header unlocks on Claude Sonnet 5.5 isn't available. The header has no effect on Claude Sonnet 5.6, and a `max_tokens` value above the standard limit returns an error. The workload is ready once its batch output fits the standard limit.
- *No:* this change doesn't affect the workload.

**Does the application use structured outputs or strict tool use?**
- *Yes:* add a stop reason check ahead of JSON parsing and ahead of running a strict tool call. Claude Sonnet 5.6 can report a rare schema mismatch with `schema_enforcement_failed`, which Claude Sonnet 5.5 doesn't return. Amazon Bedrock returns an error in that case instead, so the failure handling depends on the platform.
- *No:* the new stop reason needs no handling.